Client-side fallback bills retry by retry. This beta middleware for the Claude SDKs resends a refused Messages API request to the next model on your list, and each resend counts as a separate request at that fallback model's prices. With the Python setup below, a request to `claude-opus-5-5` that is retried on `claude-opus-4-8` has its retry charged at `claude-opus-4-8` rates. The refusal itself is also billed in some cases.

```python
from anthropic import Anthropic, BetaRefusalFallbackMiddleware

client = Anthropic(
    middleware=[BetaRefusalFallbackMiddleware([{"model": "claude-opus-4-8"}])],
)
```